Four cache markers on blocks plus one at the request's top level make five, and five is one too many on a Claude message thread (beta server-side conversation, header `message-threads-2026-08-12`). The top-level `cache_control` is not free: it is counted with the others toward the maximum of 4 breakpoints that a Messages API request with `thread` may carry. Using it leaves room for three more. Going over the limit produces a 400 with the code `thread_unsupported_request`.